**I'm the admin for our engineering org. How do I control which MCP servers our developers can run in Claude Code?**

Use managed MCP configuration. That is the Claude Code mechanism for restricting which Model Context Protocol (MCP) servers run in your organization. Policing each project's `.mcp.json` file isn't enough, since that file holds only project-scoped servers; others can come from different scopes, from claude.ai connectors, or from plugins.

You have a second control too: Claude Code permissions can be configured for MCP servers. So managed MCP configuration restricts the set of servers across the organization, and permission settings can also be applied to MCP servers.